A plant can finish setup without every answer about time. If the offset between two systems' clocks has not been tested, if planned production time has not been defined, or if a second site's shift pattern is still unknown, the item is deferred. It is written on the gaps list along with the names of the skills it affects. These deferrals follow from the rule that setup never blocks, which belongs to the `onboarding` skill of the Claude for Manufacturing plugin.